Testing infrastructure, codebase organization and team knowledge systems are the three investments that let agents ship end to end at one startup, and its faster deployments depend on them. That is the view of Dan Shiebler, co-founder of Artemis Security. He called the arrangement a flywheel the company built with Claude, in which each contribution compounds once the codebase, the knowledge base and the team are structured properly. His remarks appear in the August 2026 "Claude Code guide for startups" from Anthropic.